Claude Tag's output carries recognizable identities. In Slack, its posts come from the Claude app. On GitHub, its commits and pull requests show the Claude GitHub App and link back to the Slack thread they came from. For artifacts that Claude Tag publishes, the ability to open one follows access to the source channel, meaning the Slack channel the artifact originated in. There is no share setting to change on a published artifact.